`inferenceStreamIdleTimeoutSec`, a Claude Desktop managed configuration key, took on an additional effect in v6.28899.2 (2026-11-19): it began also lengthening the wait for a gateway that sends no keep-alive pings. There is a limit on the Code tab, where values above 900 add nothing to the wait.